The simplest event inbox for an always-on agent has three components, according to Anthropic's guide "Building always-on agents." The first is a durable list of events, usually a database table. The second is a handler, usually an HTTP endpoint, that writes events to the list. The third is a worker, usually a background service, that reads from the list. The inbox is where everything that can trigger the agent sends its events instead of calling the agent directly.